To gain the `org:admin` scope for a Claude Console organization on top of a login's usual scopes, sign in with the `ant` CLI under its own profile. Be aware that the new profile becomes active in every other shell too, so a client there that follows the active profile, such as `ant` itself, can act with admin rights until the earlier profile is restored. The flag that adds the scope is `--admin`, and this command uses it with a profile named `admin`:

```bash
ant auth login --profile admin --admin
```